**A follow-up question that arrives mid-call**

Someone types "Any news on the build?" while an MCP connector call from the last response hasn't run yet. With async tools on the Claude Messages API, users can normally get answers while slow custom tools are running, but this text has to wait. The same goes when a server tool call or a run of Claude's code is still open. Queue the question and include it once a response shows all such work complete. Until then, the `user` message is limited to `tool_result` blocks.